**HTTP 200 as the required status for Inference hooks verdicts**

HTTP 200 is the status on which an AI security server must deliver its allow or deny verdicts to Claude Enterprise Inference hooks, and the body has to be a valid verdict. Redirects aren't followed and are counted as failures. **Test connection** labels the ways a reply can go wrong:

| Result | Meaning |
| --- | --- |
| Non-200 status | The server responded with a status other than 200. |
| Unparseable response | The server responded, but the body is not a valid verdict. |
| Timeout | No verdict came back within the timeout. |